**`in_progress` in `history-import-status.json`**

`in_progress` is the state that marks an unfinished migration from a cloud provider to Claude Enterprise in `history-import-status.json`, a file written by Claude Desktop 4.16336.0 and later. The entry's `pending` field lists the steps that haven't run. An entry can keep this state until the user opens Claude again, while tasks run only in the VM sandbox, while the skills settings are off, or while Anthropic has paused a step. If someone deletes the file, Claude writes it again the next time it opens signed in to the organization.